An account director would like her weekly client summary drafted for her. She fears two things: a draft that papers over missing figures, and one that goes out before she reads it.

The reporting and handoffs starter instruction in Anthropic's Claude Tag guide for startups (November 13, 2026) addresses both. Claude Tag is Claude working in Slack, and a starter instruction tells it what to remember for a channel:

```
@Claude remember for this channel: draft each recurring report from our threads, docs, and data, and link your sources. Lead with what changed and what needs a decision. Separate what you verified from what you assumed, and flag anything missing instead of filling the gap. Post the draft in its own thread for [owner] to edit. Nothing goes out until a person approves it. If a report keeps getting the same edits, suggest updating these instructions.
```

She would put her own name in place of `[owner]`. Gaps are to be flagged, and release waits on a person's approval. Repeated edits are the cue for Claude to propose revised instructions.